`upstream requests:` and `client requests are open` are the two strings to search for in a Claude apps gateway's log when checking concurrency. The startup line containing `upstream requests:` shows the limit in effect on how many requests a replica sends upstream at the same time, 256 by default. The warning containing `client requests are open` is logged while a replica has more requests open than that limit, and it appears at most once a minute.